**Is there a leaner way than standard RAG to have Claude explore a big document collection?**

*My retrieval step eats a lot of context. Any alternative pattern worth knowing?*

Look at summary indexed documents. It is an advanced form of retrieval-augmented generation (RAG), the pattern where relevant material is retrieved from a collection and given to the model. The technique is meant for exploring a large collection of documents with Claude, such as a set of legal contracts. Compared with traditional RAG methods, it offers a more efficient way to rank documents for retrieval, and it needs less context. Claude writes a short summary of every document and then ranks those summaries against the query. The summarization recipe in the Claude Cookbook includes a code-based example.